**Building a background worker that refreshes Claude's prompt cache during pauses. We persist only the JSON body of each request. Enough?**

No. Persist the headers alongside the body. A keep-alive request (the previous Messages API request replayed with `max_tokens` set to 0 and `stream` dropped, to renew the 5-minute cache) has to go out with the original request's headers.

The one most likely to bite you is `anthropic-beta`. When the original request used beta-gated fields, those fields are still in the body your worker replays, and without the matching `anthropic-beta` header the API rejects them. Have the worker save headers and body as a pair and resend both together.